Searching a codebase for `_legacy_response` turns up import lines that have to change in the upgrade of the `anthropic` Python SDK from 0.x to 1.x. Each import or annotation of `anthropic._legacy_response.LegacyAPIResponse` describes a `.with_raw_response` result, and 1.x returns different classes from that accessor. The old class covered sync and async clients together, so the replacement depends on which client produced the value: `anthropic.APIResponse` for sync, `anthropic.AsyncAPIResponse` for async.

```python
import anthropic

def show_status(raw: anthropic.APIResponse) -> None:
    print(raw.status_code)

async def show_body(raw: anthropic.AsyncAPIResponse) -> None:
    print(await raw.text())
```